After every edit, Hamid types `/tally` in a session and reads the reply to see whether the wording and number are still right. The command comes from his Claude Code mod, a plugin whose hooks count tool calls. A test can do that reading for him.

In a mod test, `$.command.run` runs the mod's command, and the reply is in the result's `text` field, which `expect` compares with the wanted string:

```typescript
import { expect, test } from 'claude-code/testing'

test('/tally reports the tool calls the mod has seen', async ($, on) => {
  on('tool.call', () => ({ result: 'ok' }))
  await $.tool.call({ tool: 'Bash', command: 'ls' })
  await $.tool.call({ tool: 'Read', file_path: 'README.md' })

  const answer = await $.command.run({ command: 'tally', args: '' })
  expect(answer.text).toBe('Claude has made 2 tool calls since this mod loaded')
})
```

Hamid runs `claude plugin test` from the mod's directory. Mods need Claude Code v2.1.287 or later.